**SAP Fiori MCP Server: supported layouts**

The SAP Fiori MCP Server, a connector in the Claude marketplace for generating and adapting SAP Fiori elements applications with AI coding assistants, names three supported layouts. Its listing states that it "Supports List Report, Object Page, and Flexible Column layouts." List Report comes first in that statement, Object Page second and Flexible Column third, and no other layout appears in the description on claude.com.